Where does the setup file come from, and how do you check that your Amazon S3 bucket, encryption key, and roles are set up correctly? One place in the Claude Console answers both questions for customer-owned storage, the Enterprise Frontier Safeguards beta feature that holds Sealed Safety Data in a bucket you own. An Organization Admin gets the file and tests the setup in a dialog named **Connect storage**.